**A conversation about a Claude API savings estimate**

Priya had drafted a savings forecast for her team's document-summarizing service, which calls the Claude API. Tomás read it before the planning meeting.

"Where did these percentages come from?" he asked.

"Anthropic's published runs. The claude-api skill's cost guide cites them."

"Then label them as directional. They tell us which way a lever moves the bill and roughly how far. They guarantee nothing for our service until we validate them on our traffic."

She pointed to the per-model column. "Those I copied from notes I took last year."

"Replace them. Per-model figures shift with every model release. Fetch the current Pricing and Cost Optimization pages and size from those. If a measured figure there disagrees with one quoted in the skill's guide, the fetched page wins."

"Is there a faster way to build all this than by hand?"

"Run this in the project," he said, and typed:

```
/claude-api cost-optimize
```

"It opens by settling scope, quality bar and baseline. Then it covers request shape, caching, loop structure, output, batching, effort and model. You get two deliverables at the end, the cost profile and the changes."

Priya scrolled to her largest line item, which moved summaries to batch processing. "Customers do care how soon a summary arrives."

"Then add a column. Batch adds more latency than any other cost lever, and your plan to re-run failures at higher effort adds some too. Since both time and money matter to us, the report needs seconds beside the dollars."